**An Anthropic organization webhook delivery has a `webhook-id` header, and the event has an `id`. Are those two different identifiers I need to track?**

They're one identifier in two places: the `webhook-id` header holds the same value as the event's `id`, so tracking either one is enough.

You do need to track it. In the organization webhooks beta on the Claude API, an endpoint might receive the same event more than once, and the repeat arrives with the same `id`. Verify the delivery's signature, then compare the value with the IDs you have already handled and skip the work if it matches. Still answer a repeat with a `2xx` status within 5 seconds, because any other response counts as a failed attempt.